**"View and manage memory" for adding edits**

"View and manage memory" is the control that legacy Claude memory users click in the older Settings layout to add specific information to Claude's memory. It is found in Settings > Capabilities. After clicking it, the user adds the information as an edit. Seeing Memory in Settings > Capabilities is itself a sign that the account uses the legacy memory experience. In the updated Settings layout, the equivalent path is Settings > Your Claude, then "Open" or "Manage" next to Claude's memory.